**How does Anthropic get the signing keys for my identity provider when I use federated auth with Claude?**

You tell it how, on the federation issuer. In Workload Identity Federation (WIF), an issuer is the record that registers an OIDC identity provider with your organization, and its ID starts with `fdis_`.

The issuer's `jwks` field determines how Anthropic fetches the provider's signing keys. It is a discriminated union: an object whose `type` value selects the shape of the rest. The three types are `discovery`, `explicit_url` (which adds a `url`) and `inline` (which adds `keys`). For example, `{"type": "discovery"}` suits a provider that serves `/.well-known/openid-configuration` at its issuer URL. You set `jwks` when registering the issuer through the Admin API with an `org:admin` OAuth token.